**`ttlMs` may vary from page to page in MCP**

The `ttlMs` field in the Model Context Protocol (MCP) tells a client for how many milliseconds a result may be treated as fresh. Under the 2026-07-28 specification, a server MAY set different `ttlMs` values on different pages of the same paginated list. One pattern is a longer TTL (time to live) on the early pages of a stable list and a shorter TTL on the final page. This is an option, not a requirement, and every value a server provides MUST be `>= 0`.